**Tutorial: chatting with a podcast transcript in the Python SDK**

Claude's prompt caching makes it practical to place complete long-form material in the prompt, images included, without increasing response latency. Books, papers, documentation and podcast transcripts all become something users can question. This tutorial uses one episode's transcript.

**1. Begin with automatic caching.** Listeners ask follow-up questions, so this is a multi-turn conversation. A single top-level `cache_control` field lets the system manage the breakpoint, the position up to which the prompt is cached, and move it forward as the history grows.

```python
import anthropic

client = anthropic.Anthropic()
transcript = open("episode.txt").read()

response = client.messages.create(
    model="claude-opus-5-6",
    max_tokens=1024,
    cache_control={"type": "ephemeral"},
    system="Answer questions about this podcast episode.\n\n" + transcript,
    messages=[
        {"role": "user", "content": "What did the guest say about pricing?"}
    ],
)
print(response.usage.model_dump_json())
```

**2. Read the usage.** `cache_creation_input_tokens` counts tokens written to the cache. The `cache_creation` object divides those writes into `ephemeral_5m_input_tokens` and `ephemeral_1h_input_tokens`, and the total always equals the two added together. Values of 148 and 100, for instance, give 248.

**3. Move to explicit breakpoints when parts change at different rates.** If fixed show instructions precede a transcript that is swapped weekly, put `cache_control` on individual content blocks so that each is cached as a separate prefix section.

**4. Reuse the pattern for code.** A coding assistant can keep relevant sections of a code base, or a summarized version of it, where the transcript sits, which improves auto-complete and code base Q&A.